Musicians using a live-coding synthesizer write patches in a small scripting language that few people outside their community have seen. The developer adds a helper, powered by Claude Fable 5.1, that debugs those patches. Some ordinary requests are blocked and return `stop_reason: "refusal"`.

That value means the request was blocked by Claude Fable 5.1's safety classifiers. They sometimes block benign requests, and lesser-known programming languages are among the situations that raise the likelihood of such false positives.

The fix is context. Tell the model what the language is and how it works, instead of sending a bare patch. One way is to give Claude Fable 5.1 access to the language's documentation. For the synthesizer, the developer can supply the language reference and explain that patches describe oscillators and filters. False positives can still occur, so the helper should continue to check the stop reason.